**Q: Checking my understanding: if I push a new domain allowlist to a running srt process, it applies without a restart, and on Windows too?**

That's correct. In the Anthropic Sandbox Runtime (srt), `--control-fd` lets you send config lines over a descriptor while the command runs. Once a line is accepted, `network.allowedDomains`, `deniedDomains` (with `deniedDomainReasons`) and `deniedResolvedAddresses` take effect on the next connection, on every platform.

This works because the proxy that filters the sandbox's network traffic consults those lists per request, and the resolved-address check is rebuilt from the same line. Two other settings behave the same way: `network.mitmProxy` and `network.tlsTerminate.excludeDomains`, which the proxy also reads per request.